Stopping a cron schedule from firing new sessions, while leaving in-progress sessions alone, is what pausing does for a Claude Managed Agents (beta) scheduled deployment. The deployment can still be triggered by hand during that time, because only scheduled triggers are suppressed. Afterwards its `paused_reason` reads `{"type": "manual"}`. The operation is `POST /v1/deployments/{deployment_id}/pause` over HTTP, or this Python SDK call:

```python
client.beta.deployments.pause(deployment.id)
```